Expecting to need a Google service account, a developer at a public library network opens a ticket to request one. The catalog-enrichment agent runs on a self-hosted Claude Managed Agents server, and the network's gateway accepts the `rawPredict` format of Claude Models on Google Cloud (Google managed).

The ticket can be closed. With `format: vertex-raw-predict`, the server sends the gateway's own credential and gets no Google credential, so the `credentials` block is the same as for other gateway formats:

```yaml
inference:
  provider: gateway
  gateway:
    url: "https://llm-gateway.example.com/v1/projects/my-project/locations/global/publishers/anthropic/models/{model}:rawPredict"
    format: vertex-raw-predict
    model_map:
      claude-sonnet-5: "claude-sonnet-5"
  credentials:
    supplier: env
    env: { var: LLM_GATEWAY_KEY }
    send_as: { header: x-api-key }
```

Here, `inference.gateway.url` is the gateway's `rawPredict` route, and it must end in `/{model}:rawPredict`. A `model_map` value can't contain a colon in this format.